**Switching Bedrock APIs moves the beta names**

Code migrating from Claude in Amazon Bedrock (`bedrock-mantle` endpoints) to Amazon Bedrock's InvokeModel API can't leave its Claude beta names where they were. The first API receives them in a header:

```http
anthropic-beta: feature1,feature2
```

InvokeModel doesn't read them from a header, so the experimental features have to be named in the request body. Each name becomes a separate element of an array there, and that array is `anthropic_beta`, as in `"anthropic_beta": ["feature1", "feature2"]`.